An addiction recovery app gets an odd reply from the Claude API for one counseling transcript. The on-call developer wants help from Anthropic and is about to paste the whole transcript into a help request.

The transcript should stay out of it. The company uses HIPAA readiness, which lets an organization process protected health information (PHI) under a Business Associate Agreement (BAA) with Anthropic. Under that BAA, four kinds of fields are not expected to contain PHI: support tickets, workspace names, billing data, and user information (name, email, phone number). PHI typically appears in message content, attached files, and the file names or metadata associated with message content.

So the developer describes the symptom in the support ticket and reproduces it with an invented transcript. The team also keeps client details out of workspace names, billing data, and user information.